**My unattended Claude Code run, with `CLAUDE_CODE_RETRY_WATCHDOG` set, is waiting for my subscription's usage limit to reset. Can it notice if the limit clears early?**

Yes, from v2.1.305. `CLAUDE_CODE_RETRY_WATCHDOG_USAGE_LIMIT_RECHECK_MS` gives the minimum gap in milliseconds between checks on whether the limit has been lifted. If a check finds that it has, the waiting request is sent immediately.

```bash
export CLAUDE_CODE_RETRY_WATCHDOG=1
export CLAUDE_CODE_RETRY_WATCHDOG_USAGE_LIMIT_RECHECK_MS=600000
```

Use a whole number in plain digits between `60000` (one minute) and `10800000` (three hours). An unset or out-of-range value means no checks. Checking covers only a claude.ai subscription's session or weekly limit while usage credits aren't in use, and it never happens while `CLAUDE_CODE_DISABLE_NONESSENTIAL_TRAFFIC` is set.